A small nonprofit's technical director has approval to build a system of several AI agents for grant research, and his whiteboard is already crowded with a dozen boxes and arrows. He asks where he should actually begin.

For teams considering a multi-agent implementation, Anthropic's guide "Building Effective AI Agents" gives a short order of work. Start by clearly defining what the system is meant to accomplish. Then build the simplest solution that meets those requirements. Design for modularity and scalability from the beginning, because that foundation helps later when new capabilities need to be added or existing ones scaled. For the director, that means writing down the grant-research goal first, keeping only the agents it requires, and structuring them so more can be added later.